**Compliance API coverage of Cowork and Claude Code**

The Compliance API, the record of Claude conversation content, reaches beyond Claude chat. It covers Cowork through Claude, Claude Desktop and Claude Mobile, and it covers Claude Code through the CLI and Claude Desktop. This coverage is generally available for Enterprise customers. Cowork and Claude Code both run on the organization's existing Compliance Access Key and settings, so there is nothing extra to integrate.